A recurring review job can shift in cost and behavior if the model underneath it changes. That risk exists in the Claude Agent SDK whenever no model is named, because the run then falls back to the environment's default, and that default may be different later. Naming one keeps the job stable until you decide otherwise. The scheduled repository reviewer recipe in the Claude Cookbook, which uses Python, fixes its reviews to `claude-sonnet-5` by passing `model="claude-sonnet-5"` to `ClaudeAgentOptions`.